Availability in the Activity Feed, the organization activity record of Anthropic's Compliance API, is normally within 1 minute: an activity can be queried no more than a minute after it occurs. Two exceptions apply. Some activities of type `ccr_session_deleted` take longer to appear, and Security posture activities can also arrive after the one-minute mark.